Tomás, a developer at a marketing agency, was asked to wire the agency's billing system to claude.ai so projects get labelled automatically. Before writing anything, he wanted to know what had to exist first.

The first step for the Admin API for project tags happens in claude.ai, and it belongs to an organization owner: the owner creates a tag key. A tag key is a reporting category, such as cost code. Once the key exists, Tomás's integration can use the API to list tag keys, add values to a key, and set tags on a project. Since Tomás isn't an owner, his opening move is to ask one to create the key. The API has been in beta since Dec 10, 2026, for eligible Claude Enterprise organizations.